At what point should an app stop regarding someone as signed in through their Claude account? For an app that stores refresh tokens under the Sign in with Claude beta, one clear point is a failed refresh of that person's tokens with a particular error code. Anthropic won't announce that the sign-in connection, the lasting link between app and account, has ended, so the app marks the user as signed out when the refresh returns `invalid_grant`.